**`"sideEffects": false` in the Anthropic TypeScript SDK**

`"sideEffects": false` was added to the Anthropic TypeScript SDK in version 0.126.0, released on 2026-09-15, so that bundlers could drop modules an application does not use. A companion change in that version marked the SDK's classes as pure, which let bundlers drop unused classes too. Both were performance improvements.

```json
"sideEffects": false
```